Mei's team ships the same client library in two languages, and the Go version always lags behind the Python one. Her reviewers also keep repeating the same security and speed remarks on every pull request.

Both problems match patterns Anthropic reported among early users of GitHub routines in Claude Code. A GitHub routine is an automation that starts in response to GitHub repository events; routines launched in research preview on April 14, 2026. In the library port pattern, every PR merged to a Python SDK triggers a routine that ports the change to the parallel Go SDK and opens a matching PR. In the bespoke code review pattern, the trigger is a PR being opened: the routine runs the team's own checklist across security and performance and leaves inline comments before a human reviewer looks. Mei could set up one routine for each.